A film post-production studio runs a render-queue agent as a session on Managed Agents. The agent needs the studio's own functions, such as one that reports free render nodes. The TypeScript developer has started writing glue code that matches each request from the session to a local function and runs it.

The SDK already covers this job. For Managed Agents, the tool runner takes the form of a session tool runner, offered in the Python, TypeScript and Go SDKs. It runs the developer's tools for a session's custom tool calls. It does not drive the agent loop, because the session itself runs that loop.

The studio can use the TypeScript session tool runner in place of its glue code. Tool runner support for Managed Agents is in beta, covers all models, and is listed for the Claude API and Claude Platform on AWS.